**Advisor model rejected with Claude Sonnet 5.5**

*I use the advisor tool with Claude Opus 4.8 as the advisor. After I changed my main model from Claude Sonnet 5 to 5.5, the pairing stopped being accepted. Would Opus 4.7 work?*

It wouldn't. When your request runs on Claude Sonnet 5.5 (`claude-sonnet-5-5`), the advisor tool rejects three models as advisors: Claude Opus 4.8, Claude Opus 4.7, and Claude Sonnet 5. Your current advisor is on that list, and so is the substitute you proposed. Using your old main model as the advisor is ruled out too. You'll need an advisor other than these three. The restriction is one of five ways that code written for Claude Sonnet 5 can break on Claude Sonnet 5.5.